A technical writer who had worked through the cost optimization cookbook in the Claude Cookbooks opened the latency cookbook and found the insurance policy manual familiar. He wondered what was new, and why he couldn't find the letter wording in the prompt.

The manual in the `desk_agent` eval, which sits behind the latency cookbook, is the cost optimization cookbook's manual with three parts added: a settlement procedure (Section 9), a parts catalogue (Appendix A), and the assistant's three tasks (Section 10).

The letter templates and the catalogue's rows are missing from the prompt by design. The assistant reaches them through two tools, `get_template` for templates and `lookup_parts` for catalogue rows, and fetching them this way keeps them out of the prompt. To see a template, the writer has to look at what `get_template` returns.